A local redirect URI, in Sign in with Claude (beta), is one whose host is `localhost`, `127.0.0.1`, or `[::1]`. On a live app, you can add one with nothing proven, and doing so doesn't send the app back to review. The exemption narrows when a review is already underway: the local URI itself still needs no proof, but the app's homepage has to be on a proven domain before you can make any redirect URI change.